`federation_issuer_id` is the only path parameter of the Claude API's beta Get Federation Issuer endpoint. It is a string holding the ID of the federation issuer to retrieve, where a federation issuer is a registered external OIDC identity provider. These IDs start with the prefix `fdis_`, as in `fdis_01SDCCSbTxrXDpWc1phhtcfK`. The value fills the last segment of the path:

```
GET /v1/organizations/federation_issuers/{federation_issuer_id}
```